Every few weeks, a piano teacher called Henrik has to remind his AI assistant who the parents of his students are and what was agreed with them last time. He would like those details to survive from one conversation to the next.

Inkbox, a plugin in the Claude marketplace that gives an assistant its own email address and phone number, addresses this with two features. According to its listing, the assistant maintains a contact book and notes that carry context between conversations. Henrik can ask the assistant to keep the parents in the contact book and record what was agreed in notes. The contact book has its own tools, including `inkbox_contact_create`, `inkbox_contact_lookup` and `inkbox_contact_update`. Every action is scoped to the data of the single Inkbox identity that Henrik chose when he connected.